**Got "I hit an authentication error and couldn't finish this turn" from Claude in Slack. I assume the credential on one of our connected services expired, so I'm about to rotate it. Correct?**

Hold off, because this Claude Tag notice doesn't point at a service you connected. It concerns Claude's own request failing an authentication check, usually for a temporary reason such as a GitHub rate limit.

A failing connected-service credential looks different: Claude reports it as a tool error inside its reply. A seat problem has its own wording too. Someone who sends Claude a DM without a seat that qualifies for DMs gets "Your Claude account is connected, but it doesn't have access in this organization." For the notice you saw, start by having the requester mention Claude in the same thread after a few minutes.